**Q: Claude Code takes over my whole terminal, and I miss scrolling up through the conversation the normal way. Is there an off switch?**

What you're seeing is the fullscreen alternate-screen renderer, and you can opt out of it. On May 6, 2026, Claude Code 2.1.132 added the environment variable `CLAUDE_CODE_DISABLE_ALTERNATE_SCREEN`. Set it to `1` when you start Claude Code:

```bash
CLAUDE_CODE_DISABLE_ALTERNATE_SCREEN=1 claude
```

The conversation then stays in your terminal's native scrollback. One trade-off: the `/tui fullscreen` startup banner, updated in that same release, listed lower memory usage, mouse support, and auto-copy on select as benefits of the fullscreen renderer.